**How many test queries per Agent Skill? What kinds?**

Ask each author for an evaluation suite of 3–5 representative queries for every Agent Skill they submit. The queries need to span three kinds of case:

- requests where the Skill should trigger
- requests where it should not trigger
- ambiguous edge cases

For a spreadsheet Skill, for instance, a should-not-trigger query could be a user who mentions a spreadsheet but only wants to discuss the data. In an enterprise process this suite is required before approval, and the full suite must pass again before a new version is promoted.